A backend developer at a coworking company wants to load lease summaries into a database. His summaries arrive as free text, and his script has no dependable way to tell where the rent details end and the responsibilities begin.

With the Claude API, he can define the layout in the prompt. The Claude Cookbook's Python sublease summarizer asks for bullet points nested inside an XML header for each part of the summary, and it includes a short sample of the format:

```text
Provide the summary in bullet points nested within the XML header for each section. For example:
<parties involved>
- Sublessor: [Name]
// Add more details as needed
</parties involved>
```

Only one sample block is given. In the Cookbook's example run with `claude-sonnet-5-5`, the reply used the same pattern for all six categories, with tags such as `<property details>` and `<term and rent>` that code can then pick out by name.